The Benevity connector, which connects Claude to Benevity's database of verified nonprofits, is set up on Team and Enterprise plans by an organization owner in four steps:

1. Go to Admin settings > Connectors.
2. Select Browse connectors.
3. Find and select Benevity.
4. Select Add to your team.

No Benevity account or authentication is required along the way.